Remediation plans account for three of the 21 tools that Pi Security, an agentic product security platform, offers as a plugin in the Claude marketplace. Package remediation plans have both a prepare tool and a fetch tool, named `pi_package_remediation_plan_prepare` and `pi_package_remediation_plan_fetch`. A third tool, without `package` in its name, is also a fetch tool: `pi_remediation_plan_fetch`.